One teammate opens the Claude Console for Claude Models on Google Cloud (Anthropic managed) and is asked by Google to allow it, while another is never asked. How they sign in can explain the difference. The prompt, Google's consent screen, concerns the Claude Console alone and has no bearing on your code's API or SDK calls. It also isn't shown to anyone whose sign-in method is Workforce Identity Federation.